**Which Claude model do I need for non-English users?**

*I'm new to the Claude API and my users write in Portuguese and Hindi. Is there a special multilingual model I'm supposed to pick?*

You don't need a dedicated one. Multilingual support, meaning Claude's ability to read input and write output in languages other than English, is available on every Claude model. Claude Fable 5.2, Claude Opus 5.6, Claude Sonnet 5.6 and Claude Haiku 5.5 all have it, and so do earlier models such as Claude Opus 4.8 and Claude Sonnet 4.6. Performance does vary by language, with particularly strong capabilities in widely spoken ones, so test with the languages your users actually write in. Whichever Claude model you settle on, Portuguese and Hindi won't force you onto a different one.